# Five mistaken beliefs about caching tool-using Claude API requests

Prompt caching in the Claude API is driven by `cache_control` markers, which set cache breakpoints. Each belief below is wrong.

**"I can mark one member of the computer use toolset."** A member's `configs` entry does not accept `cache_control`, because all members of the toolset load as a single definition. The marker goes on the toolset entry, and the breakpoint falls after that definition. The browser use toolset works identically.

**"More markers in a batch action give finer caching."** In those two toolsets, a marker on any member `tool_use` or `tool_result` block of the turn is accepted, but it takes effect when the batch ends. Three markers in one batch behave as one breakpoint, yet all three count against the four that a request allows. Use no more than one per turn.

**"Spelling out the default effort changes the request."** Sending the default for `output_config.effort` is the same as leaving it out. An actual change of effort can invalidate the messages cache and, on some models, the tool and system caches as well.

**"Server tool results get cached in every request."** The API does add a breakpoint to the result of a server tool, such as web search, web fetch or code execution, before the next agentic-loop iteration, so later iterations in that request read the prefix from cache. It does so only if the request carries at least one `cache_control` marker.

**"Deferring tools rebuilds the strict mode grammar."** On Claude 5.5 and earlier models, the grammar for strict mode is built from the complete tool list, whichever tools use `defer_loading`. Grammar caching therefore survives dynamic tool loading.